**Choosing a JSON method by Claude model**

Someone moving JSON-producing code from Claude Haiku 4.5 to Claude Opus 5.5, Claude Sonnet 5.5, Claude Fable 5.1 or Claude Haiku 5.5 loses prefill, because those models return a 400 for a request ending with an assistant message. Two techniques from the Claude Cookbook's March 3, 2024 JSON mode recipe carry over to all models: wrapping JSON in XML tags and cutting trailing text with a stop sequence. They remain useful for free-form reasoning around the JSON or prompt-only work. If a guaranteed schema match is required, the current models provide structured outputs through `output_config.format` with a JSON schema.